# Lecture Notes: How Compaction Narrows the Prefix Check

**1. Setup.** Models with preserved thinking, such as Claude Sonnet 5.6 on the Claude API, verify returned thinking blocks with a prefix check. A block's prefix is `system`, `tools`, and the messages before it. A changed prefix makes the block invalid.

**2. Sent versus read.** Distinguish the content in your request from the content Claude actually reads. The check is defined on the first. It follows that features acting only on the second can't cause a failure. Two such features are context editing and compaction at a token threshold.

**3. A feature that doesn't inherit this guarantee.** On-demand compaction is governed by its own conditions for kept thinking to remain valid. Treat it as a separate topic.

**4. The window after threshold compaction.** Suppose a conversation has 60 messages and a threshold compaction block at message 41. The API now compares:

- `system` and `tools`, as always;
- messages 41 and later;
- when async tools are in use, every tool call that hadn't finished at the compaction block, plus the last result of that call before the block.

Messages 1 to 40 otherwise drop out of the comparison. A call started at message 38 and still running at message 41 stays in it, even though it sits before the block.

**5. Where "sent" becomes "fetched."** For a file supplied by URL, the API compares the content it retrieved. On the Claude API, an MCP tool list is handled the same way.

**Exercise.** After the compaction above, you rewrite the system prompt. Is existing thinking still valid? No: compaction narrows the messages compared, while `system` remains in scope.